**Does the desk_agent assistant take the repair shop's estimate at face value, or can whole lines get dropped?**

Lines can be dropped. Step 9.4 of the fictional Acme Insurance manual in Anthropic's desk_agent eval re-prices every estimate line against Appendix A, the parts catalogue, and never uses the shop's billed figures as is. A catalogue line whose Appendix A area is not among the areas the appraiser confirmed is not loss-related and is removed in full under EXCL-04. The Area column is used exactly as printed, so LH or RH in a part name does not change the area. Lines without a catalogue number (refinish, paint and materials, sublet, aftermarket) are never removed this way. A catalogue number is paid once per claim, and later lines with that number are removed.